A general counsel at a US platform hears from the product team that the next release will open to users in Europe. One executive assumes that EU platform rules exist mostly on paper.

The currency watch in Anthropic's claude-for-legal product-legal plugin, last verified 2026-05-10, points the other way. It describes enforcement of the EU's DSA as ramping up and cites three events: the €120M fine against X in December 2025, the formal Snapchat investigation in March 2026, and preliminary findings on TikTok and adult platforms in April 2026. Its conclusion is conditional on where the users are: if the product serves EU users, DSA obligations are actively enforced. Since the release would bring in EU users, the general counsel treats those obligations as live in the launch review.